A blank error page is what field technicians at an elevator maintenance firm see when they add the work-order connector in claude.ai. The browser has been sent to an address on the company's Claude Enterprise MCP tunnel, and the page never loads.

The technicians' browsers need a sign-in URL that they can actually reach. The developer's first task is to choose how Claude finds the OAuth endpoints for this connector and then follow that method. If the choice is a Tunnel OAuth configuration, the setting to change is **Authorization endpoint**, which should hold the reachable sign-in URL.

This symptom differs from a sign-in that succeeds in the browser while the connector never connects. That case usually involves a token endpoint that Claude can't reach.